**How do I handle a mix of ZDR-eligible and ineligible customers?**

*I'm new to this. Some of our customers qualify for zero data retention on Claude and others don't. What does the traffic layout look like?*

Split the requests in two. For the Claude models that your zero data retention (ZDR) terms with Anthropic cover, requests fall into groups according to whether the end customer (your customer) is eligible:

| End customers | Retention applied to their requests |
| --- | --- |
| Eligible | ZDR |
| Not eligible | Standard |

Giving each group its own workspace is one way to do it. That suits Claude Platform, where ZDR applies to a workspace: eligible customers' requests go to the workspace with ZDR, and the ineligible customers' requests go to a workspace with standard data retention.